# Scoping memo for a security vendor building on Inference hooks

**To:** product team
**Subject:** who can use an Inference hooks integration, and what it can do

Inference hooks let an organization send governed prompts to an AI security server, an HTTPS service run by the organization or its security vendor, which returns a verdict before inference runs. Four points define the product we can offer.

**Customers.** Only Claude Enterprise organizations have the feature. A prospect whose access is the API through Claude Platform is out of scope, and Inference hooks are not available on Amazon Bedrock or Google Cloud.

**Setup contact.** Configuration takes the `organization:manage` permission. The Owner and Primary owner roles hold it and no other role does, so onboarding has to include one of those people.

**Reach.** One hook governs conversations in all of the organization's Claude products. That includes claude.ai, Cowork, Claude Code, Claude for Microsoft 365, Claude Tag and Claude in Chrome, and the list is not exhaustive. It holds on the web, in the desktop and mobile apps, in the CLI and in Slack. File checks, which are in beta, are narrower: they miss some uploads and some of the routes by which content reaches Claude.

**Features.** Data loss prevention (DLP) is the most common deployment. The server forwards the transcript to the customer's DLP scanner and denies prompts that carry regulated or classified material. A policy engine is a second option, enforcing the customer's own rules before inference, such as model allowlists, project-scoped restrictions or working-hours controls. Either product can only allow or deny. We must not advertise masking, because rewriting or redacting a prompt is not supported.